**Keyword generation in the Pinecone RAG recipe**

Keyword generation is the step that the Claude Cookbook's recipe "Retrieval-augmented generation using Pinecone" (February 18, 2024) adds after searching with the raw question. Claude, specifically the older claude-2.1 model in this recipe, reads the user's question and produces search keywords from it. Those keywords allow a wide, diverse search over the Pinecone index, which yields more relevant product descriptions. The recipe calls the raw-question results good and presents this step as a way to optimize them further.